**Does `client.messages.parse()` guarantee me a parsed object on Claude Sonnet 5.6, or can it throw? Also seeing the odd 429 and 529 on these calls.**

It can throw. In the Python and TypeScript SDKs, `client.messages.parse()` can raise a JSON error when you use structured outputs with Claude Sonnet 5.6, so catch that error around the call.

The status codes have a possible explanation too: the API can return 429 and 529 errors when it compiles a JSON output schema. Retry requests that fail with either code. Move to the latest version of your SDK while you add both pieces of handling.